**"Account creation is blocked" in Claude with Entra ID SSO**

"Account creation is blocked" is a message Claude can show when a person authenticates through Microsoft Entra ID single sign-on (SSO) but no matching provisioned account is found. A mismatch between the SSO email and the SCIM-provisioned email produces this on Enterprise plans and in Console organizations using SCIM. With organization creation restricted, which is the recommended setting, the person is blocked entirely. Without that restriction, the outcome differs: the person bypasses the organization and creates or lands on a free personal account.